# Design note: caching and token accounting in a Claude API session that compacts

Compaction replaces a conversation's earlier turns with a summary. A session that uses it should build every request from one place, so that prompt caching (which avoids reprocessing a repeated prefix) keeps working. In this Python builder, `settings` holds the model, thinking and effort, and `cached` is a helper of your own that marks a block as a cache breakpoint.

```python
def session_request(system, messages, **more):
    return settings | {
        "max_tokens": MAX_TOKENS,
        "system": [cached({"type": "text", "text": system})],
        "messages": messages,
        "cache_control": {"type": "ephemeral"},
        **more,
    }
```

There are two breakpoints here. The first is explicit and closes the system prompt. The second sits at the end of the history, where the API puts it in response to the top-level `cache_control`.

An on-demand summary (beta) is its own request and goes through the same builder:

```python
extra = {"betas": ["compact-2026-09-04"], "compaction": {"type": "summarize"}}
summary = client.beta.messages.create(**session_request(system, messages, **extra))
```

Since model, system prompt, thinking, effort and `cache_control` all equal the conversation's, the summary request reads the cached prefix.

For accounting, note that a request which compacts before it answers, as with the token-threshold beta, runs two passes. Read `usage.iterations` to get each pass's tokens, and take the largest as that turn's prompt size.

Expect a higher peak when the summary is written in the background, since turns sent meanwhile still carry everything. A Claude Cookbook demo (November 2, 2026) recorded largest prompts of 69,755 tokens in the background, 55,674 at a threshold and 95,881 with no compaction.